The founder of a small translation startup tracks Claude spending over the year by pasting figures into a spreadsheet. Her co-founder Ravi, who writes the company's Go backend, wants to generate the trend line automatically.

Ravi's call is the cost report in the organization analytics of the Anthropic Go SDK. The beta method `client.Beta.Organization.Analytics.CostReport.List` sends GET /v1/organizations/analytics/cost_report, and its items are time buckets, meaning entries that each cover a span of time.

```go
// client is the SDK client, ctx is a context.Context
// query is an anthropic.BetaOrganizationAnalyticsCostReportListParams
report, err := client.Beta.Organization.Analytics.CostReport.List(ctx, query)
if err != nil {
	return err
}
```

`report` is a `*pagination.ReportPageCursor[anthropic.BetaAnalyticsCostReportTimeBucket]`. The shorter-named `client.Beta.Organization.Analytics.Cost.List` is another method, which calls /v1/organizations/analytics/cost and returns `anthropic.BetaAnalyticsCostItem` items.